# Troubleshooting OAuth sign-in in the MCP Inspector CLI and TUI

**The web client has no `--client-id` flag.** Five OAuth client flags exist only in the CLI (`--cli`) and TUI (`--tui`) clients of `mcp-inspector`: `--client-config`, `--client-id`, `--client-secret`, `--client-metadata-url` and `--callback-url`. In the web client, enter the same settings in the Client Settings dialog.

**The callback URL is rejected.** The value of `--callback-url <url>`, or of its fallback `MCP_OAUTH_CALLBACK_URL`, is the redirect URI sent to the authorization server. Its host has to be loopback: `localhost`, `127.0.0.1`, another `127.x.x.x` address, or `[::1]`. The local listener takes the authorization code over plaintext `http`, so every other host is refused, and no flag lifts that rule. With neither set, the URI is `http://127.0.0.1:6276/oauth/callback`.

**The TUI has no `--relogin` or `--oauth-debug` flag.** The auth group is CLI-only. It consists of `--use-stored-auth`, `--stored-auth-only`, `--relogin`, `--no-revoke`, `--wait-for-auth`, `--list-stored-auth`, `--print-handoff`, `--dpop` and `--oauth-debug`. The Server Card flags, `--server-card <url>` and `--card-var <key>=<value>`, are also limited to the CLI.

**You need the TUI's auth log.** Look for `auth.log` in `~/.mcp-inspector`, or in the directory named by `MCP_INSPECTOR_LOG_DIR`. `LOG_LEVEL` takes a pino level name and defaults to `info`. Only the TUI reads these two variables.

**A failure shows no stack trace.** Set `MCP_DEBUG` or `DEBUG` to a meaningful value and rerun:

```bash
MCP_DEBUG=1 mcp-inspector --tui
```

The launcher then appends the error stack to a top-level `--web` or `--tui` failure, and the TUI checks both variables for its own top-level failure too. The values `0`, `false` and empty mean off. A `--cli` failure is different, because it always prints its JSON error envelope instead.